An engineer at a hotel chain maintains the MCP tunnel that links a Claude Enterprise booking assistant to reservation tools. After swapping credentials in three Kubernetes clusters, he notices that each `mcp-tunnel` namespace holds an older Secret beside the dated `tunnel-connect-` one he just made. He wonders which to clean up, and when.

Deleting the old Secret is the last step of replacing a connect token, the credential that the tunnel client reads at startup. When he created the new Secret himself on a Helm install, he recorded the old name from `tunnel.connectTokenSecret` before setting the new one. Once no install uses the old token and an Owner has revoked it in claude.ai, he deletes the Secret with that recorded name in each cluster that received a new Secret.

An install where a secrets tool wrote the new token into the existing Secret keeps that Secret.